**Connector neutrality in Anthropic's small-business plugin**

Anthropic's small-business plugin, kept in the GitHub repository anthropics/knowledge-work-plugins, gives Claude skills for running a small business. These skills reach the owner's software through connectors. A plugin-wide rule, written in `shared/connector-neutrality.md`, governs how the plugin treats vendors. It covers every skill, command, reference file and onboarding flow. The file presents the rule as Anthropic's positioning for the plugin and not as a house preference: the owner's tool set decides what gets called, and the plugin never decides which vendor an owner should have.

At its center is one sentence: "Connectors in the same category are peers." A skill may not describe one of them as the default, the primary, the one that takes precedence, the fallback vendor, the alternate or the lesser path. It names what is connected and runs on that.

The finance and commerce categories show how peers are grouped. The accounting ledgers are MYOB, NetSuite, QuickBooks, Xero and Zoho Books. Payroll has Gusto and QuickBooks Payroll, and payments has PayPal, Square and Stripe. Storefront and point of sale, the category that holds orders and stock, has Shopify and Square. Whenever a list in the plugin names more than one connector, the order is alphabetical.

Peer status also decides how a skill states its requirements, which the file calls gating. The gate is a category and never a vendor. A skill that depends on accounting data asks for "a ledger (MYOB, NetSuite, QuickBooks, Xero, or Zoho Books)," and any one of the five opens the gate. The plugin's router, which picks a skill from the owner's plain-English request, has a connector map written in the same manner.